**Going Live and What Comes After: Two Sides of the Restream Plugin Compared**

The Claude marketplace listing for Restream, a live-streaming plugin, invites users to make Restream a native part of their AI workflow and calls it "an AI-powered streaming agent that gets you live everywhere with less clicking." That phrase stresses going live, but much of the tool list deals with the material that a broadcast produces.

**The going-live side** includes the account and channel tools. These are `get_current_user`, `list_channels`, `check_channel_api_access` and `check_event_channels_activation`. Their names concern who the user is, which channels exist, API access to a channel and the activation of an event's channels.

**The content side** is about video, chat, analytics and transcripts.

| Material | Tools |
|---|---|
| Clips | `create_user_clips_project`, `get_user_clips_project_details`, `list_user_clips_projects`, `create_user_clip_download` |
| Chat | `list_event_chat_messages`, `get_event_chat_history_download_url` |
| Analytics | `get_event_analytics_messages`, `get_event_analytics_viewers` |
| Transcripts | `get_event_transcript`, `list_event_transcriptions` |

Clips and chat each pair viewing with downloading. Generated clips can be browsed and then downloaded, and viewer chat messages can be read while the full chat history of a past broadcast can be downloaded.

Clips differ from the other three rows in where their input comes from. The chat, analytics and transcript tools all carry `event` in their names, whereas a shareable clip can start from an event recording, a stored video or a public video URL.